**audit-xls severity levels: how many, and what are they called?**

There are three, named Critical, Warning and Info. The audit-xls skill, which belongs to the earnings-reviewer agent plugin in Anthropic's anthropics/financial-services repository, has Claude put one of these three grades in the Severity column of every finding it reports from a spreadsheet audit. Critical marks output that is wrong, Warning marks something risky, and Info marks style or best-practice points. When Claude audits an entire workbook, the counts at each of the three levels also appear in a summary line placed ahead of the findings table.